A platform engineer at a greenhouse-automation company is writing a runbook for the pods that turn sensor readings into growing advice with Claude. One step reads "confirm the pod's login worked," and she needs to tell colleagues what a good result looks like.

The pods run on an on-premise Kubernetes cluster and use Workload Identity Federation (WIF), in which a pod's projected service account token is exchanged for an Anthropic access token. A successful exchange returns two values that the runbook can name:

- `access_token`, which starts with `sk-ant-oat01-`.
- `expires_in`, which is expressed in seconds.

A failed exchange can instead produce an opaque `401` `authentication_error` with the message `Authentication failed`. For that branch, the runbook should send the reader to the authentication history page in the Claude Console, `https://platform.claude.com/keys/workload-identity?tab=history`, which gives the deny reason.